An events company wants panelists in round frames for one show and in tall frames for another. Its engineer, Priya, needs to know which frame shapes Zoom offers and which versions support them.

The Zoom Apps SDK Layers API defines these as cutouts, in the `ParticipantCutoutShape` type:

- `"person"` (v5.9.3+) cuts out the background with AI segmentation.
- `"rectangle"` (v5.11.0+) is a rounded rectangle.
- `"standard"` (v5.11.3+) is the full uncropped video.
- `"circle"` (v5.11.3+) is a circle.
- `"square"` (v5.11.3+) is a square.
- `"verticalRectangle"` (v5.11.3+) is a vertical rectangle.

The Zoom plugin's Layers API reference says that all shapes have 30px rounded corners except `"standard"`, which has squared corners.

Priya chooses `"circle"` for the first show and `"verticalRectangle"` for the second, and notes that both need v5.11.3 or later. She passes each value as the `cutout` parameter of `drawParticipant`.